A newsroom developer starts a long fact-checking job and stares at a blank terminal, unsure whether the lead agent has handed anything to its helpers. In a Claude Managed Agents (beta API) multiagent session, where an orchestrator delegates to worker threads, delegation can be followed live on the session event stream. Three events trace it: `thread_created`, `thread_message_sent` and `thread_message_received`. The Python SDK opens the stream with `client.beta.sessions.events.stream`, and each event carries a `type`. This loop prints events as they arrive and stops when the session goes idle (`BETAS` holds the beta flags passed on each call):

```python
with client.beta.sessions.events.stream(session.id, betas=BETAS) as stream:
    for ev in stream:
        print(ev.type)
        if ev.type == "session.status_idle":
            break
```

The developer sees the thread events during the run instead of waiting for the final answer.